**Gmail and Microsoft 365 as included servers**

Both Gmail and Microsoft 365 are included as MCP servers for mail in the `human-resources` plugin, which belongs to Anthropic's knowledge-work-plugins repository. No further products are named as alternatives for this purpose. Microsoft 365 has a different status for calendars, where it is listed only as another option. The category that holds the two included mail servers is email, with the placeholder `~~email`.